# Troubleshooting: Create RBAC Group in the Claude API

This entry covers `POST /v1/organizations/rbac_groups`, the beta organization endpoint that creates a role-based access control (RBAC) group.

**Before debugging anything, check the organization type.** Only Claude Enterprise organizations have access to the RBAC Groups API, and group creation is part of that API. If your organization is not a Claude Enterprise organization, no change to the request will make the endpoint available.

**The call returns HTTP 403.** Open the response body and read `error.details.error_code`. The one code specific to this endpoint is `sandbox_egress_restricted`, which arrives with status 403. The endpoint can also return the Claude API's general HTTP errors, like any other method, so identify `sandbox_egress_restricted` by that field and not by the status number alone.

**Two groups share one name.** This is permitted behavior. Uniqueness is not enforced on `name`, so the API does not refuse a second request for `"Engineering"` on the grounds that the name is taken. Look for a script that was run twice or a request that was sent again. Distinguish the groups by `id`, not by name.

**An ID was stored in the wrong column.** The example response contains two kinds of identifier, and their prefixes tell them apart. The group's own `id` begins with `rbac_group_`, as in `rbac_group_012rppKaSVsmTo6NqRDXQXNF`. Entries in the `role_ids` array are role IDs and begin with `rbac_role_`, as in `rbac_role_016J8xVtKpDq3Wy9ZmN2hR4s`.